Adding up only the PDF files understates how big a Claude request is, because the prompt text and all other content in the payload count as well. On the first-party Claude API the total may reach 128 MB; another platform can set a different ceiling. Sending a short `file_id` from a Files API upload in place of a large PDF's data shrinks that total. The ceiling is PDF support's maximum request size.